While testing a ticket-sales server for a regional theater, Kofi pastes in a credential that was issued for the theater's separate newsletter service. The request succeeds. He wonders whether that is a convenience or a bug.

It is a bug. Under the Model Context Protocol (MCP) authorization specification (2026-07-28), MCP servers MUST only accept tokens specifically intended for themselves. The audience claim is the part of a token that identifies its intended recipient. An MCP server MUST reject tokens that do not include it in the audience claim, or otherwise verify that it is the intended recipient of the token. Kofi files the fix: the ticket-sales MCP server checks that it appears in the audience, or confirms by another means that the token was meant for it, and turns away the newsletter token.